The admin panel of a meeting-notes product has a Claude usage chart, and its developer wants a zoom control. Her first design offers five-minute, half-day and weekly steps, and she wonders which of them the platform can deliver.

None of those three is offered. The `/v1/organizations/usage_report/messages` endpoint of the legacy Usage and Cost API aggregates usage into time buckets, which are fixed intervals, and the `bucket_width` query parameter accepts `1m`, `1h` or `1d`. A zoom control maps cleanly onto minute, hour and day views:

```bash
curl "https://api.anthropic.com/v1/organizations/usage_report/messages?\
starting_at=2025-01-15T00:00:00Z&\
ending_at=2025-01-15T23:59:59Z&\
bucket_width=1h" \
  -H "anthropic-version: 2026-10-21" \
  -H "x-api-key: $ANTHROPIC_ADMIN_KEY"
```

The call requires Admin API credentials in a Claude Console organization. For a new integration, the beta Usage and Cost Analytics API is the recommended one.